**How a slide picture finds its image file**

A missing relationship, like invalid XML, can corrupt a whole PowerPoint file, as the pitch-deck skill of the Pitch Agent plugin (anthropics/financial-services) cautions. Images depend on such relationships. The picture refers to its file only by an ID:

```xml
<a:blip r:embed="rIdLogo"/>
```

That ID must equal the `Id` of an entry whose `Type` is `http://schemas.openxmlformats.org/officeDocument/2006/relationships/image` and whose `Target`, in the skill's example, is `../media/logo.png`. The entry is a `<Relationship>` element, kept in `ppt/slides/_rels/slideN.xml.rels`.